The Compliance API from Anthropic paginates in two ways. Activities, chats, and chat messages use cursors: requests send `after_id` or `before_id`, and responses return `first_id` and `last_id`. Organizations, projects, project attachments, users, roles, role permissions, groups, group members, local and remote sessions, and session messages use page tokens: requests send `page`, and responses return `next_page`. Files belong to neither group, since each file is retrieved on its own by ID.